**My client already has a Square account, so I assume that's all I need to start using the Numbers Game – Square plugin in Claude?**

No, a Square account alone is not enough. The Numbers Game – Square plugin, listed in the Claude marketplace as NumbersGame MCP Square, has two requirements. The first is a Numbers Game account with the Square connector switched on. The second is a Square account connected to a company. With both in place, an accounting firm can use the plugin from Claude to book the client's Square point-of-sale activity into that client's QuickBooks Online or Xero books, and to manage the client's Square invoices and subscriptions.